**Phase name in the event is shorter than in the printout. Mismatch?**

*Comparing the dynamic workflow my Claude Managed Agents agent printed against the run's events. One long phase name stops abruptly in the event.*

That can be ordinary truncation. In Claude Managed Agents (beta), `workflow_run.created` cuts names to 64 characters, so a longer phase name in the printed workflow should be compared with that cut in mind. The comparison itself is the right check, because the printout is rewritten from the agent's context. Make sure the event comes from the same run. If the names still differ after allowing for the 64-character cut, treat the workflow as not obtained, say so, and base your conclusions on the run's events and threads.